When will you learn that a key policy is wrong? On Claude Platform on AWS, the problem shows up as you attach the AWS KMS key to a workspace, possibly as a KMS access error, because that step tries the key with one encrypt call and one decrypt call. After the key takes effect, the calls reaching it are recorded in CloudTrail. The test is part of attaching a key for customer-managed encryption keys (CMEK).